**Q: I'm porting a service from Sonnet 4.6 to Sonnet 5. Am I right that adaptive thinking is already active and I don't have to turn it on?**

That is correct. Adaptive thinking is on by default in Claude Sonnet 5 (`claude-sonnet-5`), so you get it without opting in. Anthropic flags this as one of the points to know when migrating from Claude Sonnet 4.6.

A related item on Anthropic's migration list concerns the manual approach to thinking. Manual extended thinking with `budget_tokens` is removed in Sonnet 5, and using it returns a 400 error. When you port the service, expect adaptive thinking as the default behavior and take out any use of `budget_tokens`.